**Q: I saw `ccr_agent_proxy_credential_updated` in our Claude Compliance API feed and took it to mean somebody swapped the secret. Correct?**

No. An update to a Claude Code agent proxy credential (a stored secret that the proxy injects into requests to approved external services) can change only two things: the display name and the allowed host patterns. The secret material can be replaced only through a rotation, which `GET /v1/compliance/activities` records as `ccr_agent_proxy_credential_rotated`.

After a rotation, the replacement has the same name, profile and allowed hosts as before, but it has a new credential identifier. Everything that referenced the old credential now uses the replacement. If you track credentials by identifier, expect that identifier to change at each rotation.